**Google Cloud project for Claude Code GitHub Actions**

Claude Code GitHub Actions on Google Cloud's Agent Platform has its trust configuration set up in a Google Cloud project dedicated to Claude Code. The trust configuration is what makes Google Cloud accept the OpenID Connect (OIDC) token that GitHub issues to the workflow. Enable five APIs in the project:

- IAM
- Resource Manager
- Service Account Credentials
- Security Token Service
- Agent Platform

After they are enabled, request model access in that same project.